**Reaching a submodule or extra repository on a self-hosted runner**

To work in a submodule, or in a repository that a Claude Code self-hosted runner session didn't start with, use `cd` or put `--add-dir <path>` in your wrapper. These routes are needed under workspace trust because of a breaking change released December 17, 2026, in 2.1.352, which made `EnterWorktree` refuse both kinds of target.

```
--add-dir <path>
```